An onboarding script at a logistics software vendor runs its steps back to back for each new freight carrier: link the carrier's Amazon Bedrock project to its user profile, then attach storage. One morning the storage step stops with a `ConflictException`, and the developer starts rechecking the bucket ARN for typos.

The script is setting up Enterprise Frontier Safeguards (EFS), the arrangement that keeps retained Claude prompts and responses in storage the customer controls. In that flow, a `ConflictException` from `aws bedrock put-project-data-retention-storage` has a specific meaning: Anthropic's approval has not yet reached AWS. The cause is timing, so the remedy is to wait a few minutes and run the command again.

The developer changes the script so that it treats this exception as a signal to pause and retry the storage step, and it moves on to enrolling the project once the save succeeds.